A cloud administrator setting up LiteLLM for his company's Claude for M365 Office add-ins reaches for the provider API key that several internal services already share. His reasoning is that `config.yaml` lists a single model, so the gateway can't do much else with the key.

That assumption is wrong. LiteLLM has pass-through routes, which can forward any provider path using the gateway's provider credential. These routes need no entry in `config.yaml`, so reading the file doesn't reveal everything the gateway can forward.

Before users connect, he should give the gateway a provider credential that is used only for this gateway. In the example configuration that routes to the Anthropic API, that credential is the one read through `api_key: os.environ/ANTHROPIC_API_KEY`. LiteLLM is a third-party proxy, and Anthropic does not endorse, maintain, or audit its security.